A freelance sound engineer named Tobias Okafor uses Claude Code on a Max account to write scripts that rename batches of audio files. He had heard about a newly announced feature and could not work out how to turn it on.

He was looking for Buddy, and it starts from a typed command. The claude.com changelog entry for Buddy gave a single instruction: "To start, type /buddy in Claude Code." For Tobias, that meant opening Claude Code and entering:

```
/buddy
```

Two conditions came with the announcement. It named Pro, Max, and Ultra accounts, and it gave Buddy's availability as running through January 3. Tobias's Max account was among the three listed, so typing `/buddy` in Claude Code within that period was his way to begin.